Two business partners running a small design agency in Zurich each paid for an individual Max subscription, one at the 5x usage level and one at 20x. They doubted that a prize of free Max months meant anything to people who already had the plan. The Claude 4 Invite Contest, a referral sweepstakes open to Free, Pro and Max users, covered this case with a coupon. A winner already on Max received $100 off for four months, beginning the month after the current month. For the partner on Max 5x, that meant four months completely free. The partner on Max 20x would get the same $100 off coupon but would still pay $100 per month to remain at the 20x usage level.